**Starting from nothing: MCP Apps opened from an entry point**

No prompt and no prior messages exist when someone launches an MCP App directly from Claude's Artifacts page, so the app's UI can't rely on either. In Claude on the web, every such launch through an entry point creates a fresh conversation instead of continuing an earlier one. The rendered instance of the UI that appears in this situation is called a view, and developers of global entry points design it for that blank start.